Lower overhead for security, compliance and billing, plus a cohort of users learning together, came from consolidating an organization on a single AI tool. According to the Claude case study, that was what the move to Claude for Nonprofits represented for one South Australian nonprofit. The adoption had started with a single team member's personal use of Claude and grew organically from there. The organization was YMCA South Australia.